A developer of a news-summary service wants the backup model for declined articles to have its own instructions, so she adds `system` beside the backup's name. The Claude API answers with a 400 error.

She is using a list in the `fallbacks` field of the server-side fallback beta (header `server-side-fallback-2026-07-01`), which retries refused requests on named models. An entry allows exactly five keys: `model`, `max_tokens`, `thinking`, `output_config` and `speed`. Every other key is rejected. A valid shape, where the model must be a permitted fallback for the requested one, is:

```json
"fallbacks": [{"model": "claude-opus-5", "max_tokens": 2048}]
```

A valid list can still end early. Some refusal categories are excluded from server-side fallback. When the requested model or any fallback model refuses with one of them, the API stops trying models and returns that refusal.